# What an event leaves out

Several events in Claude Managed Agents (beta) carry less than their names suggest. A handler that knows the gaps avoids reading data that is not there.

**No reasoning text.** `agent.thinking` signals that the agent is making forward progress through extended thinking. The thinking content is not included. Its neighbor `agent.thread_context_compacted` is also about process: it reports that conversation history was compacted to fit the context window.

**No guaranteed `evaluation`.** A call to a prebuilt tool such as bash appears as `agent.tool_use`, and a call to an MCP server tool appears as `agent.mcp_tool_use`. Both carry `evaluated_permission`, and usually `evaluation` (`Evaluation` in C# and Go), which show how the call was evaluated. Code must tolerate a missing `evaluation`. Neither event holds the tool's output, which follows in `agent.tool_result` or `agent.mcp_tool_result`.

**No unchanged fields.** `session.updated` is sent when an update request changed at least one field, and it lists only what changed. Merge it into a cached session rather than replacing the cache. The update applies on the next turn.

**No budget unless one exists.** `session.usage` is a snapshot of cumulative usage totals and tracked list cost. The budget is present only for a session that has one.

**No withheld content.** Message content can include this block:

```json
{"type": "redacted"}
```

It is a placeholder for content withheld by Anthropic model policy and has no other fields. Only the platform emits it. A user event that contains one is rejected with a 400 error.